`cobrowse-sdk-api.md`, the Cobrowse SDK API reference in the rest-api skill of the partner-built Zoom plugin in Anthropic's knowledge-work-plugins repository, is meant for endpoint discovery and inventory. It sets itself apart from the skill's `examples/` directory, which it refers to as `../examples/`. That directory is to be used for orchestration patterns, and it is not the canonical source of path names.